One base-URL setting drives every Anthropic call in a subtitle-generation service. The developer is adding customer approval and disconnect features and plans to append the new paths to that same address.

Claude Platform OAuth, a beta service, needs a second setting because its traffic is divided between two hosts. These endpoints live on `auth.claude.com`:

- The approval page: `https://auth.claude.com/oauth/authorize`
- Pushed authorization requests (PAR): `https://auth.claude.com/v1/oauth/par`
- Tokens: `https://auth.claude.com/v1/oauth/token`
- Revocation: `https://auth.claude.com/v1/oauth/revoke`

The Claude API stays at `https://api.anthropic.com`. Calls for user profiles, the records that represent customers, go there, and so do requests that bill a customer. The developer keeps the existing setting for those calls and adds one for `auth.claude.com`.